**A credential configuration file for gateways outside GKE, Cloud Run and GCE**

A Claude apps gateway that isn't on GKE, Cloud Run or GCE can still leave its `vertex` upstream's auth block empty (`auth: {}`) when calling Google Cloud's Agent Platform. It needs a credential configuration file placed on the gateway, with the `GOOGLE_APPLICATION_CREDENTIALS` variable holding that file's path. This command creates the file:

```bash
gcloud iam workload-identity-pools create-cred-config
```

The mechanism is Google's Workload Identity Federation, which must be set up before the file is created. Where a token file serves as the credential source, it has to be refreshed ahead of the token's expiry.